`cargo add anthropic --features <feature>` is the command that switches on an optional part of the Anthropic Rust SDK, the beta async library for the Claude API. Replace `<feature>` with the name of a Cargo feature, which is a named option that a crate offers. To get the client for Claude Models on Google Cloud (Google managed), for instance, pass `vertex`:

```bash
cargo add anthropic --features vertex
```

The same form works for the other features of the `anthropic` crate, such as `admin` or `test-util`.